A developer on Claude Models on Google Cloud (Anthropic managed) whose logs show only tokens per day has some converting to do before requesting higher limits. The form in the Claude Console wants the busiest minute. If that minute has 500,000 input tokens, of which 350,000 are read from the cache, the figure to report is 150,000, since cache reads don't count toward input-token limits for most models (cache-aware ITPM). That value goes in **Input**, next to **Output**, under **Peak tokens per minute**, and both apply to each model chosen in **Which models?**.